Claude Approvals works out the verdicts for each changed file in a fixed order: policy file, then rules, then verdicts.

1. **Policy file**: the nearest enforcing one that covers the file and contains a rule with a `verdict` key that applies.
2. **Rules**: those that apply to the file, either in that policy file or marked `nested: inherit` in a policy file higher up.
3. **Verdict per rule**: the rule's own, or the one from its first true `override`.

A rule applies when it matches the file, its `mode` is `enforce`, and its `if` is true or absent.